Something has to tell Claude which Skills exist before it can decide to use one, so a small piece of each Skill is loaded at startup whether or not it is ever triggered. That piece comes to around 100 tokens per Skill. It consists of two values from the YAML frontmatter, the Skill's `name` and its `description`. In Agent Skills on Claude Platform, this always-loaded portion is Level 1, also labeled Metadata.